**Installed Claude Code natively, but the batch script error remains**

A Windows developer can run the native PowerShell installer and still see the Python Claude Agent SDK reject a batch script:

```powershell
irm https://claude.ai/install.ps1 | iex
```

This happens when `cli_path` is still set to the `.bat` or `.cmd` file, because the SDK performs no discovery while that option has a value. Delete it from `ClaudeAgentOptions`, or change it to the location of a `claude.exe`. Another way to obtain that executable on x64 Windows is the `claude-agent-sdk` wheel that ships with it. The aim in every case is a native executable, which clears `Refusing to execute batch script`.